To let a caller disable a client-level setting for just one request, an on/off option has to take both the on value and the off value. A value the caller chose deliberately wins over the environment, except when the caller asks the environment to override it. Any default an option has must be stated in that option's doc comment. All three requirements come from the `CLAUDE.md` contributor file of `anthropic-sdk-typescript`.